After twenty years in Bash, Oskar expects Ctrl+W to erase everything back to the last space, and the Claude Code prompt keeps surprising his fingers.

The `keybindingFlavor` setting, added in Claude Code 2.1.238 (August 20, 2026), addresses this. Its default is `"classic"`, which that release left unchanged. Oskar sets it to the other value:

```json
"keybindingFlavor": "readline"
```

With `"readline"`, Ctrl+W in the prompt deletes back to the previous whitespace, as in Bash.

Version 2.1.239 (August 21, 2026) extended `"readline"` to the word keys. Alt+F and Ctrl/Option+→ stop at the end of the word, Alt+D deletes to the end of the word, and Ctrl+Y pastes that text back. Punctuation separates words for these keys. Oskar needs 2.1.239 or later to get both sets of behavior.